**How do I see which roles exist in our Claude organization through the API?**

*We're inventorying roles and I'd rather not do it by hand. Is there a single call for this?*

There is. The Claude Compliance API has an endpoint called List Compliance Roles, which returns the roles that belong to one organization. Send a `GET` request to this path, putting the organization's UUID where `{org_uuid}` appears:

```
GET /v1/compliance/organizations/{org_uuid}/roles
```

The roles arrive in the response's `data` array, one object per role. If the organization has more roles than one response holds, the `has_more` and `next_page` fields let you fetch the rest in further requests.